The design of a new insulated lunch container is final, and its product manager has settled on the countries where it will be sold. His remaining question is whether patents held by others could stand in the way of selling it there.

That question is called freedom to operate (FTO), and the Patsnap IP Plugin for Claude, made by Patsnap, has a skill for it: ip-fto-search. The skill is for freedom-to-operate research on a confirmed product and its target countries, and he has both ready. It screens candidate patents, lets the user choose which ones go into claim analysis, and builds claim charts.

The middle step belongs to him. After the screening, he picks which candidate patents receive the closer analysis of their claims.